`JWT_AUDIENCE` is a required line in the LiteLLM `config.yaml` for Claude Desktop gateway single sign-on. It sits under `environment_variables`, and its value is the client ID of the application registered in the identity provider:

```yaml
environment_variables:
  JWT_AUDIENCE: YOUR_CLIENT_ID
```

If the line is left out, the gateway accepts tokens issued to any application in the tenant, not just the one registered for Claude Desktop.